**Keeping skill and plugin names out of analytics**

Names such as those of skills and plugins reach Anthropic as part of Claude Code usage telemetry, which belongs to the product analytics of Claude Desktop on third-party (3P). The same stream reports which features are adopted, session counts, UI interactions, and the answer a new user gave to the app's question. It holds no prompts or responses. To switch the whole category off, an administrator sets the managed-configuration key `disableNonessentialTelemetry` to `true`. With a bootstrap server, the category stays off unless the server's response sets that key to `false`.